**Do Fable and Mythos models accept pictures?**

*I know the Opus, Sonnet and Haiku names, but Fable and Mythos are new to me. Can they take images, and is that a beta thing?*

They can, and vision is a stable feature rather than a beta. These are the supported models in the 5 generation:

- **Fable**: claude-fable-5-2, claude-fable-5-1, claude-fable-5
- **Mythos**: claude-mythos-5-2, claude-mythos-5-1, claude-mythos-5
- **Opus**: claude-opus-5-6, claude-opus-5-5, claude-opus-5
- **Sonnet**: claude-sonnet-5-6, claude-sonnet-5-5, claude-sonnet-5
- **Haiku**: claude-haiku-5-5

Vision is supported on claude-mythos-preview too, as well as on several 4.x models. Through the Claude API, images are sent as `image` content blocks. On Amazon Bedrock and Claude Models on Google Cloud (Google managed), only base64-encoded image sources are available.